**The container ID and its two jobs in Skills requests**

The container ID, read in the Python SDK as `response.container.id`, is the value that connects one Claude Messages API request using Agent Skills to the next. The caller copies it into the `id` field of the new request's `container` object, beside the `skills` list. It serves in two cases: an ordinary follow-up message, and a request that resumes work after a `pause_turn` stop reason, which marks a paused long-running Skill operation.

```python
container={
    "id": response.container.id,
    "skills": [{"type": "anthropic", "skill_id": "xlsx", "version": "latest"}],
}
```